**Showing a commerce business its actual day**

An owner who runs a commerce business wants a business snapshot to reflect what was ordered, what revenue came in and where fulfillment stands. Anthropic's small-business plugin (GitHub repository anthropics/knowledge-work-plugins) meets that need by letting its one-page snapshot skill draw orders, revenue and fulfillment status from a connected commerce platform. The skill is business-pulse, and the platform it names for this purpose is Shopify.